Stall lineups at a farmers' market change through the morning, so a shopper app's developer copies two options from a colleague's config into a tool entry still typed `web_fetch_20250910`.

Neither option is part of that basic version of Claude's web fetch tool. Both are optional and arrived in later versions. `use_cache`, which controls whether cached content may be returned, requires `web_fetch_20260309` or later. `response_inclusion`, a control for agentic workflows, requires `web_fetch_20260318` or later. For fresh lineups, this Messages API entry is enough:

```json
{"type": "web_fetch_20260309", "name": "web_fetch", "use_cache": false}
```

Using both options means moving to `web_fetch_20260318`. The `use_cache` default is `true`, and bypassing the cache increases latency, so it suits rapidly changing sources or explicit requests for fresh content. Microsoft Foundry deployments hosted on Azure support only `web_fetch_20250910` and therefore neither parameter.